Some cells in a contract review spreadsheet are pale yellow, some are gray and most have no color. A corporate secretary asked to help check the file wonders what the shading means. In the workbook defined by the Excel Output Spec of the tabular-review skill (corporate-legal plugin, Anthropic's anthropics/claude-for-legal repository), cells on the `Review` sheet are filled according to their state.

A cell with no fill is in the state `answered`. A light yellow fill, `#FFF2CC`, marks either `unclear` or `needs_review`. A light gray fill, `#EFEFEF`, marks `not_present`. Because two states share the yellow, the color alone does not say which applies. The `Flags` sheet lists those same yellow cells, one per row, and includes a State column.